A pottery-supply marketplace sketches six uses for Claude: one product blurb on demand, a live glaze-advice chat, a stock lookup that Claude can call, an offline pass over old listings, reuse of a long repeated prompt, and replies in a fixed format. The lead developer fears that this means learning several different services.

All six belong to the Messages API. In the same order, they are single requests, streaming chat, tool use, batch processing, prompt caching, and structured outputs. The Messages API is the primary of the two Anthropic surfaces documented by the `claude-api` skill. The other is Claude Managed Agents (beta), meant for server-managed stateful agents, which this list doesn't call for.

The skill is an open-source Agent Skill bundled with Claude Code. Asking Claude Code to help build any of these features with the Claude API activates it automatically, and typing `/claude-api` invokes it directly.